**Q: I posted a reply in a Claude thread by mistake and deleted it a minute later. Claude knows to ignore it now, doesn't it?**

It doesn't. Deleting a reply in a Claude Tag thread sends Claude no notification, so it keeps the version it already read. Removing the reply from Slack also leaves it in the session's transcript, the record of that working session. To take back what you said, post a new reply in the same thread, for example "disregard my earlier note about the venue." Deleting the thread's first message is a different case: that one stops Claude's work and closes the session.